`ToolChoice`, `ToolUseContent`, `ToolResultContent`, `ModelPreferences` and `ModelHint` are Model Context Protocol (MCP) schema types that SEP-2577 (created 2026-04-14, Final) deprecates as part of Sampling, the feature through which servers request LLM completions from the client. `ToolChoice` controls model tool selection during sampling. `ToolUseContent` and `ToolResultContent` are the tool use and tool result content blocks in sampling messages. `ModelPreferences` carries server preferences for model selection, and `ModelHint` carries hints for model selection. They remain in the schema during the deprecation period.